# Troubleshooting the Accounting Email Listener

This entry covers common problems with `accounting_email_listener.py`, the Python Gmail listener in the email-agent demo of anthropics/claude-agent-sdk-demos that applies a 'finance' label to accounting emails.

## Symptom: authentication fails

Confirm first that `credentials.json`, the OAuth client file downloaded from Google Cloud Console, is in the correct location, the email-agent directory. If the problem remains, delete `token.pickle`, the saved Gmail token, and authenticate again. Both files are sensitive, so never commit them to version control while moving or replacing them.

## Symptom: nothing gets labeled

Three things are worth checking:

- Whether the emails contain the keywords that the listener matches on.
- Whether the Gmail API permissions are in place.
- Whether the messages fall inside the search time window, which covers the last 7 days by default.

## Symptom: rate limits

The script already pauses 0.5 seconds between one labeling operation and the next. If you still hit rate limits, raise that delay in the `run_once()` method. Google Cloud Console shows the API quotas, and Gmail API error messages appear in the listener's console output.

## Symptom: tracking looks wrong

The listener prevents duplicate labeling by writing the ID of each processed email to `processed_emails.json`. Open that file when you suspect a tracking issue and see which IDs have been recorded.